**Server-judged tool approval in Managed Agents**

Safe calls allowed, high-risk calls denied, one call at a time: that server-side judgement, based on the tool, the call's input and the session's content up to that point, comes from setting a built-in tool's `permission_policy` to `{"type": "auto"}`. An undecidable call does not always fall back to asking the user. It evaluates to ask, but some causes produce a deny, such as an organization running out of credits or hitting a spend limit. The policy is part of the Claude API's `POST /v1/agents` body, in beta under `anthropic-beta: managed-agents-2026-04-01`.

```json
{"name": "edit", "permission_policy": {"type": "auto"}}
```